**Seat tiers in Claude for Government**

Seat tiers control model access for people who use Claude Desktop with Claude for Government. A user has a seat tier, and the tier has models enabled; before deployment, administrators should confirm that each user has a seat tier with at least one enabled model. Editing the configuration profile on a device is not how models are granted or removed. That profile points the app at Claude for Government and, on managed devices, hides the claude.ai sign-in option.